Threshold compaction, a Claude Messages API beta that summarizes older context at a token threshold, handles its results statelessly. The compaction runs on the server, and its results are returned in the API response and round-tripped through it. Claude Platform gives this behavior as the detail accompanying the feature's zero data retention eligibility, under which restrictions apply to Covered Models.